A field technician carries the verified Claude installer to an Ubuntu workstation at a remote site. The install stops with `Failed to fetch`, since the machine can't reach any package mirror.

The offline Linux package of Claude Desktop on third-party (3P) is normally installed from the folder that holds the `.deb`:

```bash
sudo apt install ./claude-desktop-offline.deb
```

When `apt` can't reach a mirror, the technician runs this instead:

```bash
sudo apt install --no-install-recommends ./claude-desktop-offline.deb
```

The second command leaves things out. It skips the packages for tasks, for the sandbox in Code sessions and for SSH remote sessions. It also skips `gnome-keyring`, which the app needs to save sign-ins and encrypt saved keys, unless the device has KDE Plasma. He must install the skipped packages before people start work. If `Failed to fetch` appears again, he first installs the package that the message names.